**Cloud environments page: first step to allow a domain**

The **Cloud environments** page in admin settings (claude.ai/admin-settings) is where an Owner edits a shared environment for Claude Code cloud sessions. With the unified HIPAA configuration applied, allowing a domain in one shared environment begins there: the Owner opens the environment for editing and selects **Limited** under **Network access**. The **Allow network egress** toggle at **Organization settings > Capabilities** isn't part of this procedure and stays as it is.